**Where do I get the biggest model selection for automatic retries after a refusal?**

*Still picking a platform, and I want the most options.*

Four places share the widest list for client-side fallback, the beta SDK middleware that retries a refused Messages API request on another model. They are the Claude API, Claude Models on Google Cloud (Anthropic managed), Claude Models on Google Cloud (Google managed), and Microsoft Foundry (hosted on Anthropic). Each supports the same twelve models:

- Claude Fable 5.2, 5.1 and 5
- Claude Mythos 5.2, 5.1 and 5
- Claude Opus 5.6, 5.5 and 5
- Claude Sonnet 5.6 and 5.5
- Claude Haiku 5.5

The two Amazon Bedrock options, Claude Platform on AWS, and Microsoft Foundry (hosted on Azure) each support fewer than twelve.